Omar, a security analyst at a manufacturer, asks colleagues to email him every skill and plugin before they upload it to Claude so he can skim it for anything suspicious. The queue is growing and people forget.

His company is on the Claude Enterprise plan, where custom roles include a capability called Skill and plugin security scanning. It gives members the ability to run a scan on skills and plugins when they're uploaded, to catch possible security concerns. That places a check at the moment of upload.

Someone who manages roles can grant it at Organization settings > Roles in the custom roles used by the people who upload. As with other capabilities, it must be enabled at the organization level, and it reaches only members whose role is set to "Custom."